Developers who want sample code for the Zoom Probe SDK can find it on GitHub, while the SDK itself is published on npm. The Zoom plugin for Claude, a partner-built plugin in anthropics/knowledge-work-plugins, points to each in its Probe SDK reference map: the sample source is the repository zoom/probesdk-web, and the package name is `@zoom/probesdk`.